**The Messages API request, part by part**

The Messages API answers at `https://api.anthropic.com/v1/messages`. A cURL call to it carries an authorization header plus two more: `anthropic-version: 2026-10-21` and `content-type: application/json`. The `-d` flag passes a JSON body with three fields. `model` names the model, `max_tokens` holds a number such as 1024, and `messages` is an array of objects that each have a `role` and a `content`.

```bash
curl https://api.anthropic.com/v1/messages \
  -H "Authorization: Bearer $(ant auth print-credentials --access-token)" \
  -H "anthropic-version: 2026-10-21" \
  -H "content-type: application/json" \
  -d '{
    "model": "claude-opus-5-6",
    "max_tokens": 1024,
    "messages": [{"role": "user", "content": "Hello, Claude"}]
  }'
```